# Looks broken versus works as intended: self-hosted sandbox demos in claude-quickstarts

Some behavior of the self-hosted sandbox demos in anthropics/claude-quickstarts resembles a bug and is deliberate. The first three comparisons concern `openshell/`, which runs a worker for each Managed Agents session in an NVIDIA OpenShell sandbox restricted by `policy.yaml`.

| What you see | What it seems to mean | What is happening |
|---|---|---|
| `failed to download skill`, or `DENIED` on `/v1/skills/...` or `/v1/memory_stores/...` | The policy is missing entries by mistake. | The policy permits just the six routes needed by a session without skills or a memory store, and the worker goes on without the skill. |
| `stream disconnected; reconnecting` about 10s after a start or just after `openshell policy update` | The network is unreliable. | Loading a policy makes OpenShell close open connections. The worker reconnects and recovers any tool call it missed. |
| Many stopped `shs-*` entries in `openshell sandbox list` | Cleanup has failed. | A stopped sandbox keeps `/workspace` for the session's next message, and no step removes it afterward. |
| `start.sh` runs `unset ANTHROPIC_API_KEY ANTHROPIC_AUTH_TOKEN` | Credentials are being thrown away. | The sandbox host is meant to run on the environment key alone. |

Skills that a session needs should be baked into the image, and memory is the job of the `docker-memory/` demo. During a policy load, `openshell logs` shows a matching entry, `DENIED api.anthropic.com:443 [reason:L7 tunnel closed before inspection because policy changed ...]`, which needs no action.

Old sandboxes can be removed in one command, but it also deletes running sandboxes and their decision logs, so it should wait until no session is live:

```
openshell sandbox delete $(openshell sandbox list --selector app=shs-openshell --names)
```

The `unset` line appears in the `start.sh` of all four poller demos (`docker/`, `docker-memory/`, `archil/`, `openshell/`) and in `openshell-policy/start.sh`. The demos' runbook says not to "fix" it.